**What the Anthropic SDK does and doesn't do with spans**

Anthropic SDK tracing assigns the SDK one job: emitting OpenTelemetry spans within the application's own code, for requests it sends and tool uses the tool runner runs. Delivery is a separate job that the SDK doesn't perform. It belongs to the OpenTelemetry exporter, the component that the application sets up to pass spans onward, and that exporter sends them to the observability platform.